A link to an arbitrary date range in the TRES Finance ledger has two valid shapes: explicit start and end dates with the date mode set to `Custom%20date`, or the same dates with no date mode given. Combining explicit dates with the `All%20time` or `Last%2030%20days` modes is ruled out. The tres-ledger-link skill of the TRES Finance plugin for Claude Code states this rule for the `fromDate`, `toDate` and `dateType` parameters.

```
?fromDate=2026-01-01&toDate=2026-03-31&dateType=Custom%20date
```